An integration test written by Kwame keeps failing even though the identity provider appears to have been registered with Anthropic. His assertion expects status 201, a habit from other services.

The test calls the Claude API's Create Federation Issuer endpoint, `POST /v1/organizations/federation_issuers`, which records an external OpenID Connect (OIDC) provider that the organization trusts for workload identity federation. Success is HTTP 200. The returned object has `type` set to `"federation_issuer"` and an `id` that is a tagged ID, as in this excerpt from the example response:

```json
{
  "id": "fdis_01SDCCSbTxrXDpWc1phhtcfK",
  "type": "federation_issuer"
}
```

The example ID begins with `fdis_`. Kwame changes the assertion to expect 200, checks `type`, and stores `id`. His test credentials must be an OAuth access token with the `org:admin` scope, as the endpoint does not accept Admin API keys.